Google Cloud Support handles access problems on Claude Models on Google Cloud (Anthropic managed), while Anthropic Support handles API errors. The division reflects who does what in this offering: Google Cloud handles access and billing, and Anthropic runs the Claude API that your project reaches. Take an access problem to https://cloud.google.com/support. Take an API error to https://support.claude.com/en/articles/9015913-how-to-get-support, which is also the route for questions about models and rate limits.